**What the scVI-Tools skill bundle provides for each model**

The scVI-Tools skill bundle is a single skill that gives Claude access to deep learning-based single-cell analysis. For each scvi-tools model that it covers, it provides three things: a step-by-step workflow, guidance on parameter tuning, and troubleshooting. The covered models include scVI for batch integration, PeakVI for chromatin accessibility analysis and TotalVI for CITE-seq data, among others.